Owen's consultancy checks the engineering standards cited in its proposals, and he has Claude look them up online. One answer leaned on a forum post and another on a reseller's page. He can only stand behind official sources.

Unless a request says otherwise, nothing limits which sites the web search tool in the Messages API can search, and the open web is full of such pages. The fix is `allowed_domains`, a field in the tool's entry that limits search results to the sites Owen names:

```json
{
  "type": "web_search_20260209",
  "name": "web_search",
  "allowed_domains": ["csagroup.org", "cwbgroup.org", "ontario.ca", "canada.ca"]
}
```

Here the first two sites belong to the bodies that publish these standards and certify to them, and the other two belong to governments. Each item is a bare domain with no `https://`, and its subdomains are included.